The `.pkg` of Claude Desktop 7.37095.0 or later is the macOS installer that gives users with standard accounts automatic updates without an administrator prompt. In a third-party (3P) deployment, an administrator deploys it over an earlier install when the app came from an older `.pkg` or sits in `/Applications` from the `.dmg`. Prompts can still appear on Macs that several people use. macOS can also ask a user on a Mac with a bootstrap server or the admin console, until the app has downloaded that configuration once for the user.